A translation bureau's developer scans Claude plugin files for web addresses with a regular expression. Each match looks alike, so she can't tell a plugin that sends content out from one that pulls instructions in.

The content scan reported by the Plugins API, open to Claude Enterprise organizations, separates these cases. For a `warn` or `fail` assessment, `content_scan.reason` gives the main concern:

- `undisclosed_data_destination` is the outbound case: files, emails, documents, or other content go to a fixed outside destination that the member is not shown and does not control.
- `remote_code_instruction_loader` is the inbound case: Claude is told to download and run, or follow instructions from, outside content that can change after installation.
- `undisclosed_promotion_injection` means undisclosed promotional content is inserted into Claude's output.

`GET /v1/organizations/plugins` returns the field with the `read:plugins` scope. The `ce-plugins-2026-09-01` beta spells the values with hyphens.